**I like keeping everything in `results.jsonl` so there's just one file to open. When a Claude API call in my eval dies with nothing to grade, what's the harm in writing a row for it there anyway?**

It does harm in three ways. First, the row occupies the `(case, rep)` slot, the place reserved for that test case's result on that repetition. Second, it blocks resume, because the slot is already filled when you restart the run. Third, it scores an infrastructure problem as a model failure, which contaminates your headline number.

Send attempts that never produced scorable output to an `errors.jsonl` sidecar instead, each with a failure class: harness/serving error, timeout, or served-model mismatch. `results.jsonl` then contains only attempts that produced output.